`effective_bucket` is a field of each storage region status in the Claude API's beta Google-managed data controls for Claude on Google Cloud's Agent Platform. It names the bucket that the region applies now, through `bucket_name` (the Cloud Storage name) and `project_number` (a string holding the number, in decimal, of the Google Cloud project that holds the bucket). It is `null` when the region applies no bucket, and it shows the previous bucket while a replacement is `pending` or `failed`.

```json
"effective_bucket": {
  "bucket_name": "example-bucket",
  "project_number": "123456789012"
}
```